**What are the trade-offs between the two ways of trialing file rules in Inference hooks?**

With Inference hooks on Claude Enterprise, file checks (beta) can be tested either from the settings page or inside your AI security server.

1. **Shadow mode.** Write down your current **Mode**, then switch to shadow mode, where verdicts come back but a deny blocks nothing. There's no files-only version, so prompts and tool calls stop being blocked too.
2. **Allow and log.** Keep your **Mode**, return `allow` for every file frame, and record the verdict you would have returned. Prompt and tool call enforcement continues. The cost is that failed file frames count toward the circuit breaker, and a trip halts prompt checks as well.

The first option suspends blocking everywhere, while the second exposes prompt checks to failures in new file code.